**Traffic spikes get our apps throttled by the Claude API. What's the "too many requests" handler called in Java, PHP, Ruby, Go and Rust?**

Throttling arrives as HTTP 429, and each SDK spells the check differently:

- Java and PHP: catch `RateLimitException`.
- Ruby: rescue `RateLimitError`.
- Go: test `apierr.StatusCode == http.StatusTooManyRequests`, where `apierr` is a `*anthropic.Error` filled by `errors.As()`.
- Rust: match `CallError::Api(error) if error.kind() == ApiErrorKind::RateLimit`.

A 429 can also mean that you reached your monthly spend cap. In Java, PHP and Ruby, the rate-limit class catches that narrower error too: `EnforcedSpendLimitReachedException` in Java and PHP, `EnforcedSpendLimitReachedError` in Ruby. If you handle the spend cap separately, write its handler above the rate-limit handler so that it gets the error first.